Three pieces of latency work need no quality test at all: profiling where a Claude API application spends its time, listing the available options, and drafting diffs. Declaring any of those diffs a win is different, because that claim depends on evidence that the answers did not get worse on this workload. That evidence comes from an eval. For a project that has never had one, the subcommand that creates it is `/claude-api build-eval`.